A training coordinator is reworking an onboarding presentation. He needs a copy of the second slide placed later on, and he wants the leftovers of removed slides gone from the file.

Anthropic's `pptx` skill (in the anthropics/skills repository) has a script for each step, both working on the deck unpacked from its ZIP into a folder:

```
scripts/add_slide.py unpacked/ slide2.xml [--after slideN.xml]
scripts/clean.py unpacked/
```

`add_slide.py` duplicates a slide, or a `slideLayoutN.xml` layout file, and does all the package bookkeeping. It can also take a `.pptx` directly when given `-o out.pptx`. `clean.py` deletes slides, media and rels (relationship entries) that are no longer referenced. Order matters here: the skill says to run `clean.py` only after `<p:sldIdLst>`, the deck's list of slide ids, is final.